A data scientist at a logistics startup spends days adjusting the wording of instructions for an AI model. He wants a number from a peer showing how much of that tuning time a tool might remove.

Spencer Fox, Principal Data Scientist at ZoomInfo, gave one in Anthropic's May 20, 2024 announcement of the prompt generator, the Anthropic Console feature in which Claude creates prompt templates from a task description. Fox said: "We built a new RAG application and reached MVP in just a few days, reducing the time it took to refine prompts by 80%." RAG stands for retrieval-augmented generation, and MVP for minimum viable product.

Fox also credited the feature with showing him new methods: "It highlighted techniques I hadn't been using to boost performance, and significantly reduced the time spent tuning our app." The 80% figure is Fox's report about ZoomInfo's own project.